**Q: We operate Claude Code self-hosted runners. Does an on-demand runner still exit 0 when its work order is superseded, and what happens to sessions stuck waiting on a connector approval?**

It exits 1. Versions 2.1.321 and 2.1.322 had changed that exit code to 0, and Claude Code 2.1.323 (November 12, 2026) reverted it to 1 for an on-demand runner whose work order was superseded.

The same release changed waiting sessions. A session sitting at a connector's approval prompt or sign-in inside a running tool is released as paused when it reaches the idle or lifetime limit. If the answer arrives late, the session resumes from a fresh clone.